**My agent generated a report inside its sandbox. How do I get it out?**

Have it save the report in `/mnt/session/outputs/`. Files that a Claude Managed Agents (beta) agent writes there become available through the Files API, scoped to the session. List them by passing the session ID as `scope_id`, a filter that requires the `managed-agents-2026-04-01` beta header. In the Python SDK:

```python
files = client.beta.files.list(
    scope_id="sesn_abc123",
    betas=["managed-agents-2026-04-01"],
)
for file in files:
    print(file.id, file.filename)

content = client.files.download(files.data[0].id)
content.write_to_file("output.txt")
```

Outputs show up shortly after the agent finishes writing, sometimes a few seconds after the session goes idle. If your report is missing, list again after a short delay. A file's upload is complete once it appears in the list.